A junior backend developer keeps copying the same credential lookup into every function that talks to Zoom for a different client company. Her lead asks for one place that always uses the right customer's credentials.

The Zoom plugin's Marketplace Publishing & ISV Guide wraps per-customer calls in a `ZoomAPIClient` class constructed with an account ID:

```javascript
class ZoomAPIClient {
  constructor(accountId) {
    this.accountId = accountId;
  }
  
  async request(method, endpoint, data = null) {
    const token = await getValidToken(this.accountId);
    
    const response = await axios({
      method,
      url: `https://api.zoom.us/v2${endpoint}`,
      headers: {
        'Authorization': `Bearer ${token}`,
        'Content-Type': 'application/json'
      },
      data
    });
    
    return response.data;
  }
}
```

Every request first calls `getValidToken`, which returns that account's stored access token and refreshes it if it has expired. The call then goes to `https://api.zoom.us/v2` plus the endpoint, with an `Authorization: Bearer` header and `Content-Type: application/json`, and returns the response data. Creating one client per account keeps each call tied to its customer.